**Same Bedrock setup, different hosts**

Run a self-hosted Claude Managed Agents server on your workstation, and `AWS_ACCESS_KEY_ID` or `AWS_PROFILE` can sign its requests to Amazon Bedrock. Run it where the host provides a pod identity or a task role, and that identity can do the signing. In each case the lookup is done by the default credential chain of the AWS SDK. A credential alone isn't enough, because the AWS account also needs your models enabled.